Every citation gets flagged as unverified in Anthropic's legal-clinic plugin (claude-for-legal repository) unless a research tool is connected, and once one is connected, citations are checked against a current database. For that reason a professor is advised to connect the tool ahead of the first memo or case review. Claude Code users authorize it at the moment a skill asks, while Cowork users go to Settings → Connectors. Claude delivers this advice near the end of setup, as the plugin's cold-start-interview skill directs.